Farmers using a crop-advice app get readings from a soil-sensor vendor and explanations from Claude. Both parts of the backend use the same Python HTTP library. While moving to `anthropic` Python SDK 1.x, the developer is tempted to swap that library everywhere with one find-and-replace.

That would edit too much. SDK 1.x moved its HTTP layer from `httpx` to `httpx2`, the maintained, API-compatible fork, and the change matters only where objects cross into the SDK. The candidates are the modules that import the old library:

```bash
rg -n -F -e 'import httpx' -e 'from httpx'
```

For each hit, the question is whether the module hands an `httpx` object to the Anthropic SDK. Those modules need the change. The sensor-vendor calls are unrelated and stay on `httpx`. Any project that ends up importing `httpx2` directly should declare it as `httpx2>=2.0`.